A workflow might run a tool, return the result, and then pass along a handoff note in a system message. Another might use that same spot to deliver a decision. In both cases, on Claude Opus 5.6, the note or decision shouldn't be sent by itself. The migration step, which holds for Messages API code regardless of the model it ran on before, is to give that system message an introductory line.